**What's the Ruby call to archive a vault in Claude Managed Agents?**

Use `client.beta.vaults.archive` and give it the vault's ID as a positional argument. A vault is the Managed Agents object that holds credentials for MCP servers, and its methods sit in the beta namespace of the Ruby SDK.

```ruby
require "anthropic"

client = Anthropic::Client.new

vault = client.beta.vaults.create(
  display_name: "Alice",
  metadata: {external_user_id: "usr_abc123"}
)

client.beta.vaults.archive(vault.id)
```

The ID is the one returned at creation time, with the `vlt_` prefix, such as `"vlt_01ABC..."`. Note that the method is called on `client.beta.vaults` itself, one level above `client.beta.vaults.credentials`, which is where individual credentials are added and rotated.